**Q: Are "Can't reach api.anthropic.com" and "Couldn't load your organization's configuration" the same error? We manage Claude Desktop through the Enterprise Admin Console.**

Both involve `api.anthropic.com`, which devices need at every launch and while the app runs, but they call for different checks.

**Can't reach api.anthropic.com** means you need to restore access to that host. Claude Desktop retries in the background, and it retries immediately if the user quits and reopens it.

**Couldn't load your organization's configuration** calls for finding out whether something else is replying. Check for a proxy or web filter that answers in place of `api.anthropic.com`, for example by returning a 403 block page.